**Three scopes of Claude model documentation: one model, a pair, a generation**

How many models does one Anthropic document describe? For Claude, the answer depends on the document. Anthropic's detailed documentation of a model is called a system card or, for Claude 2 and Claude 3, a model card. The Claude Platform docs gather links to these documents on a page titled "Model cards", at https://platform.claude.com/docs/en/resources/overview, which is where a developer looks up the document for a specific model. The documents come in three scopes.

*One model.* Most cards are devoted to a single named model, even when another model carries the same version number. Claude Opus 5 and Claude Sonnet 5 show this: Opus 5 is described at https://www.anthropic.com/claude-opus-5-system-card, while Sonnet 5 has a different document at https://www.anthropic.com/claude-sonnet-5-system-card.

*A pair.* Five system cards put two models in the title:

1. Claude Opus 5.6 and Sonnet 5.6
2. Claude Fable 5.2 and Mythos 5.2
3. Claude Fable 5.1 and Mythos 5.1
4. Claude Fable 5 and Mythos 5
5. Claude Haiku 3.5 and Sonnet 3.5

*A generation.* Three documents name only a generation number and cover the models of that generation:

- Claude 4 System Card: https://www.anthropic.com/claude-4-system-card
- Claude 3 Model Card: https://www.anthropic.com/claude-3-model-card
- Claude 2 Model Card: https://www.anthropic.com/claude-2-model-card

Scope cannot be inferred from a family name. Opus and Sonnet are documented apart at version 5 and together at version 5.6, so a reader who needs both models opens two documents in the first case and one in the second.